Nadia copied a sample chat bot into her startup's own repository. While preparing the first commit, she notices that the sample keeps one generated file out of version control, and she can't tell whether she should do the same.

The file is `claude-lock.json`, from the Slack × Claude Managed Agents quickstart (`managed-agents/slack`). Running `ant apply agents environments` writes it, recording the IDs of the agent and environment it creates, and the bridge between Slack and the agent reads those IDs from it.

The anthropics/claude-quickstarts repository ignores `claude-lock.json` because every reader creates their own resources. That reason is specific to the shared repository, and the Slack quickstart's README gives different advice for Nadia's case: "In a project of your own, commit it." She should add `claude-lock.json` to her commit.